The app behind a museum's audio guides has Claude write narration scripts through a save tool, and now and then the arguments arrive mangled. Its current habit is to drop the call in silence, so Claude never learns that nothing was saved.

The save tool has `eager_input_streaming` set to `true`. This turns on fine-grained tool streaming in the Claude Messages API, which sends tool input without buffering or validating it, so the joined fragments can be invalid or incomplete JSON. The app cannot run the tool on such input. It should report the failure to Claude in a `tool_result` content block with `is_error` set to `true`.

One case is handled differently. When a strict tool call's block stays open with its input cut short, the app sends no error result and leaves that call out of its next request.